**If I pass Markdown to a pane in my Claude Code mod, won't the user just see the raw `#` signs and backticks?**

No, as long as the mod uses the `Markdown` element, one of the interface elements a Claude Code mod draws with. It applies the formatting and drops those marks. A heading appears in bold with its `#` characters removed. Inline code appears in color, and the backticks around it are gone. A quote is drawn in italics with a bar along its left side. Take this element:

```javascript
Markdown({
  text: '## Release notes\n\nOne `flag`:\n\n> Quoted text',
})
```

The terminal pane shows "Release notes" in bold, the word `flag` in color, and "Quoted text" in italics behind a bar. The content goes in `text`, not in `children`.